**Switching Claude billing from the App Store to direct**

*I've been subscribed to Claude through the iOS App Store and would prefer a direct subscription. I assumed I could just flip the billing over today, mid-cycle. How is it done?*

The move takes two steps, and the second one waits for your current term to finish. First, cancel the App Store subscription. Then, once the current subscription term ends, resubscribe to Claude directly. The process is the same for App Store subscribers on iOS and on Android. If promotions are your motive, since App Store subscribers can't use them at this time, note that Claude promotions are generally only for first-time paid plan users, and having been a paid subscriber in the past makes an account ineligible.